**Someone told me that Claude Code stopped following HTTP redirects for MCP. My connector's server issues redirects. Is it broken now?**

No, redirects by a connector's own server are unaffected. The change in Claude Code 2.1.299 (October 14, 2026) was narrower than what you heard, and it came in two parts.

First, requests to claude.ai's connector proxy and to Anthropic-hosted MCP servers stopped following HTTP redirects. Second, MCP requests in cloud sessions and self-hosted runner sessions stopped following HTTP redirects from the session's MCP proxy.

What matters is who sends the redirect. Claude Code 2.1.299 doesn't follow one from those proxies or from an Anthropic-hosted MCP server, while one from your connector's own server is handled as before.